`match_subject_prefix` is the deny reason shown in the Claude Console's authentication history when a GitHub token's `sub` claim format doesn't match the Workload Identity Federation (WIF) rule. The `sub` claim encodes the repository and trigger context, and its trailing segment varies among `ref:...`, `environment:...` and `pull_request` events. This mismatch is the most common GitHub Actions-side cause of a failed exchange for Claude API access.